**Claude Platform on AWS and Claude Models on Google Cloud (Anthropic managed)**

Claude Platform on AWS and Claude Models on Google Cloud (Anthropic managed) are two inference providers available to Claude Desktop on third-party (3P), the deployment mode in which the organization configures where model requests go. Although their names mention AWS and Google Cloud, both send your users' conversations to Anthropic. Anthropic's Commercial Terms of Service govern those conversations.